A lawyer juggling several separate files wants each triage result stored with the right one. In Anthropic's privacy-legal plugin (repository anthropics/claude-for-legal), the use-case-triage skill handles this through matter workspaces, checked under `## Matter workspaces` in the practice-level CLAUDE.md. For in-house users `Enabled` is `✗` by default, so practice-level context is used. When workspaces are enabled and no matter is active, the skill asks her to run `/privacy-legal:matter-workspace switch <slug>` or say `practice-level`. With a matter active, it loads that matter's `matter.md` for specific context and overrides, and writes outputs here:

```
~/.claude/plugins/config/claude-for-legal/privacy-legal/matters/<matter-slug>/
```

The skill also tells Claude never to read another matter's files unless `Cross-matter context` is `on`.